Every HTTP 429 looks the same to the retry loop that Hannah wrote for her news-tagging service: it assumes requests are arriving too fast and slows down. Late in the month the loop keeps running and the 429s keep coming.

On the Claude Messages API (`POST /v1/messages`), two 429 errors concern spending, and `error.details.error_code` in the response body tells them apart:

- `contract_spend_limit_reached` means the organization has reached the spend limit of its contract.
- `enforced_spend_limit_reached` means the organization has crossed the monthly API usage threshold of its API tier.

The first refers to a contract and the second to an API tier. Hannah changes her handler to read the code, and when either one appears it alerts the colleague who manages the company's Anthropic account, naming the limit that was hit.